A freelance developer building a grocery assistant asks for basket handling to be added and wants proof that changing a quantity works. In the commerce-builder Claude Code plugin (anthropics/commerce-agents), cart, checkout and presentation are not flows, because every agent carries those tools. The `/add-commerce-flow` command treats a request to "add cart" or "add UI" as checking the base tools and pinning their behaviors in eval cases.

For a shopping agent, those base-tool behaviors are pinned once, and there are four. Saying "make it three" updates the line in the cart, checked with `cart_item_count`. A browse turn never writes, checked with `never_calls`. Checkout is staged and never reported as placed. A turn that owes no UI component sends none, checked with `no_ui`. The base tools include `get_cart`, `add_to_cart`, `update_cart_item`, `remove_from_cart` and `checkout`.